"The command came from the model, not from a stranger on the internet," argues a developer whose flashcard app builds vocabulary decks from uploaded word lists. She plans to pipe each requested command straight into a shell on her server.

That reasoning doesn't hold for the Claude API's bash tool (`bash_20250124`). It is a client tool: Claude returns a `tool_use` block naming a command, and her application executes it in a bash session it owns. The application runs whatever Claude requests, so every command should be treated as untrusted input.

In practice, the safety checks are hers to build. The session belongs in an isolated environment, such as a container or a virtual machine, running as the least-privileged user that can do the work. On top of that come allowlist validation before execution, resource limits, a log of commands and output, and redaction of secrets from output.